To get from a user's query to a final answer, an agent can repeat three steps until its task is complete: think, ask its tools to search or read, and take in the results they send back. Only once that repetition finishes does the user receive the answer. Anthropic documents this sequence as the communication flow of its Claude Agent SDK research agent, in the file `research_agent/architecture_diagram.md` under `claude_agent_sdk` in the `anthropics/claude-cookbooks` repository. The messages there are labeled Query, Think, Search/Read, Results and Answer.